Who the recipient is to the sender affects a cease-and-desist letter's tone, its approver, and whether it gets drafted without escalation. The most sensitive case is a current customer or partner, which escalates automatically under the practice profile and is flagged before any drafting. Former licensees, ex-employees and former partners likely fall under contract provisions, which should be cited. Resellers and channel partners call for an adjusted tone and a look at the soft-letter path, whereas competitors and strangers are standard. The `cease-desist` skill in Anthropic's claude-for-legal ip-legal plugin sorts this out in send mode's Step 3.